**Q: Same tool runner code, two machines: one finishes the web search task, the other hands back a half-done answer with no exception. What differs?**

**A:** Compare the SDK versions. The Claude API returns `stop_reason: "pause_turn"` when its server-side tool loop hits the iteration limit, and the tool runner (beta) treats that differently by release.

From Python `anthropic` 1.1.0 and TypeScript `@anthropic-ai/sdk` 0.121.0, the runner resumes the paused turn by itself, with each resume counting toward `max_iterations`. Earlier releases end the runner on the paused turn and return it as the final message without any error, which matches your half-done answer. On those older releases, handle `pause_turn` in a manual loop: append the paused response unchanged as an assistant message and send the request again.